# Administrator's timeline: keys, Bundles and Workspaces in the Anthropic Ruby SDK

This timeline follows three administrative areas through four releases of the Anthropic Ruby SDK in December 2026.

**2026-12-14, version 2.21.0.** Admin API keys became manageable from Ruby: the release added listing, reading, updating and deleting them. The API key list gained filters for type and principal, and `key_type` was introduced. Claude Tag Bundles received read-only repositories.

**2026-12-18, version 2.23.0.** The Workspace field `safeguards_storage` accepted a new value, `none`, for zero data retention.

**2026-12-21, version 2.24.0.** One of the previous week's additions was withdrawn. The endpoint that deletes Admin API keys was removed, seven days after deletion had been added.

**2026-12-22, version 2.25.0.** Claude Tag Bundles grew in two ways. The SDK gained support for creating and renaming them, and for their credentials and domains.

Reading the dates together gives three practical points for someone scripting administration in Ruby:

- A script written against 2.21.0 through 2.23.0 that deletes Admin API keys depends on an endpoint that 2.24.0 removed, so that step has to come out.
- A script that creates a Claude Tag Bundle, renames one, or works with its credentials or domains needs 2.25.0, even though read-only repositories date back to 2.21.0.
- A script that sets `safeguards_storage` to `none` needs 2.23.0 or later.